`group_by[]=speed` separates standard usage from fast mode usage in Claude Platform's legacy usage report, and adding `group_by[]=model` makes the comparison per model. Filtering uses a different parameter, `speeds[]`, which accepts `standard` and `fast`.

```text
group_by[]=speed&group_by[]=model
speeds[]=fast&group_by[]=model
```

The first line compares both speeds, and the second shows fast mode alone. Either one is added to `/v1/organizations/usage_report/messages`, the usage endpoint of the legacy Usage and Cost API for Claude Console organizations.